`renderPreview()` is the example function in the design-playground template of the Playground plugin's playground skill (anthropics/claude-plugins-official). It renders the live preview by writing values from `state` straight into the inline styles of the preview element. The function fetches the element with `document.getElementById('preview')` and then sets properties such as border radius and padding, appending `'px'` to each value.

```javascript
function renderPreview() {
  const el = document.getElementById('preview');
  el.style.borderRadius = state.radius + 'px';
  el.style.padding = state.padding + 'px';
  el.style.boxShadow = state.shadow
    ? `0 ${state.shadowY}px ${state.shadowBlur}px rgba(0,0,0,${state.shadowOpacity})`
    : 'none';
}
```